A name ending in `_act` marks an action tool in one accounting plugin for Claude, setting it apart from the plugin's tools that end in `_query`. The listing shows seven such names:

```
transactions_act
transactions_transfer_matches_act
transactions_document_links_act
categories_act
classes_act
counterparties_act
rules_act
```

They come with Kick, the Claude marketplace plugin used to search, categorize, edit and report in the Kick accounting ledger.